**Matching a flagged message to a cloud identity**

To tie a Safety Case's flagged message to a cloud caller, check which values the beta Safety Cases API supplies for your platform. Claude Models on Google Cloud (Anthropic managed) gives the project's number in `provider.project_number` and the caller's identifier in `subject`. Claude Platform on AWS gives an AWS-signed IAM principal ARN in `provider.signed_principal`, plus a `subject` identifier. If that identifier is the ARN of a role session, its session name may have been the caller's choice. These fields belong to the `federated_actor` sender type.